When a generated agent is meant to run at a particular moment, the request sent to Claude should say so. An author who wants a test-generating agent, for example, can state that it should be triggered proactively after code is written, not just when someone explicitly requests it. This advice on stating activation conditions up front is one of the generation tips in the AI-Assisted Agent Generation Template, found in the agent-development skill of the plugin-dev plugin (anthropics/claude-plugins-official).